**Q: One of the holdings was only added recently. Does that mess up the performance comparison in the rebalance review, and would I even be told?**

It can shorten the comparison, and you should be told. According to the portfolio-rebalance-review skill in Claude for Financial Advisors, the platform's performance comparison tool silently narrows to the window that both the current and proposed portfolios cover. The skill therefore tells Claude to say when a recently added holding makes that shared window short, and how short, because "an eight-month comparison presented as a multi-year one is worse than no comparison at all."

Claude is also told to quote what the platform returns rather than recompute it, and to state the advisory fee that the platform applied.